**Q: I'd like to keep Claude's reasoning text out of the response, but won't that break multi-turn conversations?**

Use the `display` field, which controls how thinking content appears in the response. In the Claude API's beta Messages API (`POST /v1/messages`), both the `enabled` and `adaptive` thinking configurations accept it, with four possible values: `summarized`, `omitted`, `updates` and `titles`.

The value you want is `omitted`. It redacts the thinking content but still returns a signature for multi-turn continuity:

```json
{"thinking": {"type": "adaptive", "display": "omitted"}}
```

By contrast, `summarized` returns thinking normally. The default for `display` depends on the model, so set it explicitly when your application relies on one behavior. The thinking `type` values that are accepted also vary by model.